**`StandardCopyOption.REPLACE_EXISTING` when saving a download**

`StandardCopyOption.REPLACE_EXISTING` is the third argument in the Anthropic Java SDK's pattern for storing a binary response on disk, and it lets the copy overwrite a file already at the target. The first two arguments to `Files.copy` are `response.body()` and the destination path. The `HttpResponse` from `client.files().download(...)` is opened in a try-with-resources statement. Below, `params` holds the download parameters and `path` is the destination as a string.

```java
try (HttpResponse response = client.files().download(params)) {
    Files.copy(
        response.body(),
        Paths.get(path),
        StandardCopyOption.REPLACE_EXISTING
    );
} catch (Exception e) {
    throw new RuntimeException(e);
}
```